**Comparison: two security capabilities in Claude Enterprise custom roles**

Custom roles on the Claude Enterprise plan, which grant or restrict features for members set to "Custom," include two capabilities with security in their names. They examine different things and are granted separately.

| | Skill and plugin security scanning | Claude Security |
|---|---|---|
| Looks at | Skills and plugins | Your code |
| Purpose | Catch possible security concerns | Find and fix security vulnerabilities with Claude |
| Detail to remember | The scan runs when skills and plugins are uploaded | Starting fixes needs Claude Code cloud sessions |

A member who uploads skills or plugins and wants them checked needs the scanning capability. A developer looking for vulnerabilities in a codebase needs Claude Security.

The dependency in the last row is easy to miss. Claude Code cloud sessions is the capability for running Claude Code sessions in the cloud, and its effect reaches beyond that. When it is off, users can't start fixes in Claude Security, and they also lose Claude Code remote control. A role meant for developers who will start fixes should therefore grant cloud sessions together with Claude Security.

Other coding capabilities are listed on their own and are chosen separately. Access to Claude Code comes from the capability named Claude Code, and faster model options for Claude Code come from Fast mode. For a developer who should work in Claude Code with faster models and start vulnerability fixes, the role would grant four entries: Claude Code, Fast mode, Claude Security, and Claude Code cloud sessions.